**Deleting one memory versus deleting a whole memory store on Google Cloud**

Removing a single memory and removing the store that contains it are checked against different IAM permissions on Claude Models on Google Cloud (Anthropic managed). Deleting the whole store is the only operation under `memoryStores.delete`. A call to `DELETE /v1/memory_stores/{memory_store_id}/memories/{memory_id}` is grouped instead with creating a memory, changing a memory and updating the store. That group needs `memoryStores.update`, which comes with the predefined roles `roles/claude.user` and `roles/claude.admin`.